**Previewing breakage before dropping `budget_tokens`**

A developer may want to see what a move to adaptive thinking would break in a Claude API project before any code changes. Claude can run that check from a prompt that begins as follows, then cites the migration guide's URL and closes with "Don't edit code.":

```text
/claude-api check what moving off extended thinking changes in this project
```

To carry out the migration, the prompt starts with `/claude-api migrate from extended thinking to adaptive thinking in this project` and cites the same guide. Both prompts use the `/claude-api` command.